**When `setup-zoom-websockets` recommends WebSockets**

The `setup-zoom-websockets` skill in the Zoom plugin for Claude lists four situations in which WebSockets should be chosen over webhooks for Zoom events. The first is when real-time, low-latency updates are critical. The second is when security is paramount, with banking, healthcare and finance named as examples. The third is when you don't want to expose a public endpoint, and the fourth is when you need bidirectional communication.